Rosalind leads a product support team, and her action items come from everywhere: a message thread, an email from a customer, a meeting, an internal wiki page, a ticket. She copies them into her list by hand and sometimes forgets to update the original. She wants them found for her and kept in step.

With the Productivity plugin for Claude, users connect their work tools via MCP, the connection method that the plugin's marketplace listing names. Five kinds of tool are listed: chat, email, calendar, knowledge base and project tracker. Connecting them provides automatic action item discovery and task syncing. Discovery addresses Rosalind's manual copying, and syncing addresses the mismatch between her list and her other tools. The plugin keeps tasks in a markdown list that Claude reads, writes and executes against.